**Which Claude Code version can add a connector from the terminal?**

On a Team or Enterprise plan, Claude Code v2.1.332 is the earliest release that can add a remote MCP server to your claude.ai account from the command line. People on Pro, Max, or Ultra plans can do so starting with v2.1.330. Whatever the plan, Claude Code has to be signed in with a claude.ai login. These are the conditions for `claude mcp add --web`, which turns the server into a connector, meaning an MCP server stored on the claude.ai account.